The US claim-chart framework, covering the all-elements rule, the doctrine of equivalents, prosecution history estoppel and §284/§289 damages, does not transfer to other patent systems, according to the infringement-triage skill in Anthropic's ip-legal plugin (claude-for-legal repository). When non-US jurisdictions are in scope, the skill has Claude say that it can flag the issues a US analysis surfaces, but that infringement and validity calls require jurisdiction-specific review. Its example is a product manufactured in China and sold in the EU, which needs CNIPA (Chinese patent office) and EP (European patent) analysis.